**Q: Writing error handling for the Google data controls update call. Is the HTTP status enough to branch on, or is there a finer code?**

A finer code exists. The Claude API beta endpoint Update Google-Managed Project Data Controls puts its specific code in `error.details.error_code` of the response body, which matters because several codes share one status. Its codes include:

| HTTP status | `error.details.error_code` |
|---|---|
| 400 | `cmek_not_approved` |
| 400 | `storage_not_approved` |
| 400 | `key_profile_mismatch` |
| 400 | `organization_not_eligible` |
| 403 | `sandbox_egress_restricted` |
| 503 | `authorization_check_unavailable` |

The table is partial: the endpoint has further codes, such as `external_key_not_found` (400) and `storage_in_use` (409). It can also return the API's general HTTP errors, so keep a fallback branch for those.